Tomás, a financial analyst who writes Python, wants Claude to take closer looks at dense charts until it can answer. His script calls the API once, receives a request for a crop instead of an answer, and exits.

He needs an agentic loop, meaning repeated Messages API calls with tool results fed back in. The Claude Cookbook's manual zoom-tool loop makes this call on every pass, where `ZOOM_TOOL` defines a crop-and-magnify tool:

```python
response = client.messages.create(
    model=model, max_tokens=8192, tools=[ZOOM_TOOL], messages=messages
)
```

It then checks the response in a fixed order:

1. If `stop_reason` is `pause_turn`, append the turn and continue.
2. If there are `tool_use` blocks, run them, append the results and continue.
3. If `stop_reason` is `max_tokens` and the content holds no text, ask once for a concise answer.
4. Otherwise, join the text blocks and return them.

The loop has no iteration limit, so Tomás should add one for production.